Finding every TypeScript file beneath one directory, every JavaScript file anywhere in a tree, or files with either of two extensions takes one pattern each in Claude Code:

```
src/**/*.ts
**/*.js
*.{json,yaml}
```

The double asterisk `**` is what descends through directories recursively. Matches come back ordered by modification time, and the list has an upper limit. A truncation flag in the result signals that the limit was reached, so Claude can try a tighter pattern. These patterns go to the Glob tool, which macOS, Linux, and WSL sessions omit by default and Windows sessions include.